**I'm new to this. My coworker says that with unified Claude I still have to decide up front whether I want chat or Cowork. Is that true?**

No, that choice is the thing it removes. Unified Claude, which Anthropic released in public beta on October 8, 2026 for Team and Enterprise plans, brings chat and Cowork together as one place to work. Members of an organization that has turned the beta on no longer pick between the two before they start. Every conversation begins as a chat, and Claude continues that same conversation if the task turns out to need code to be run or files to be worked with.